When an LLM gateway returns 401 or 403 to a test request for the Claude Office add-in, the token is wrong. Getting 429 shows that auth succeeded but the chosen model has no quota, and getting 404 shows that the gateway has no route for that model name; in both cases trying the other model is the next move. Only 200 confirms a working model. These readings apply to the one-token smoke test, with `max_tokens` set to 1, in the `claude-for-msft-365-install` setup wizard.